**Logs arrive, traces and tool results do not**

At a public works agency using Claude for Government, an engineer sees log entries from the Office add-ins but an empty trace view, and no sign of what any tool returned.

The agency's Claude for M365 OpenTelemetry collector is delivered by an administrator-managed settings document, and the add-in follows that document. It includes only the content categories the administrator selected. It sends log records for prompts, model calls, and tool calls to `{your_url}/v1/logs`. It sends spans, the records that make up traces, only while the administrator has turned traces on.

Tool content has its own conditions. Tool inputs arrive only if the category for tool inputs is selected. Tool outputs need two things: the category for tool outputs selected and traces turned on. The engineer should ask the administrator to turn traces on and select the tool outputs category.